Emeka pasted a ten-paragraph design analysis into the chat of a Model Context Protocol (MCP) working group. It scrolled out of sight within a day and drew no replies.

MCP groups have two channels with different jobs. Each working group or interest group has a Discord channel for quick questions and coordination, and responses there are best effort. Long-form technical discussion goes to GitHub Discussions in the modelcontextprotocol/modelcontextprotocol repository, which are triaged weekly.

Emeka's analysis belongs in a GitHub Discussion at https://github.com/modelcontextprotocol/modelcontextprotocol/discussions/, with Discord kept for short questions and coordination. A group may also have its own Discussions category on request. Leads are granted the roles needed to manage and moderate both the Discord channel and the Discussions.